**Sending the gateway streaming test from PowerShell**

To check from PowerShell that an LLM gateway streams properly for Claude Code, place the request JSON in a variable and pipe it in. The request asks `claude-sonnet-4-6` to count to 3 with `"stream": true` and `max_tokens` of 16:

```powershell
$body = '{"model": "claude-sonnet-4-6", "max_tokens": 16, "stream": true, "messages": [{"role": "user", "content": "count to 3"}]}'
$body | curl.exe -N -X POST "https://llm-gateway.example.com/v1/messages" `
  -H "Authorization: Bearer <developer-key>" `
  -H "anthropic-version: 2023-06-01" `
  -H "content-type: application/json" `
  --data-binary '@-'
```

Here the tool is `curl.exe -N` with `--data-binary '@-'`. Bash and Zsh users call `curl -N` with identical headers and pass the JSON inline through `-d`.